Expect to send Delete project more than once for a session-heavy project. This Compliance API endpoint, open only to Claude Enterprise organizations, deletes a project in claude.ai's new projects experience along with its remote sessions, and a project with many sessions can take several calls to finish. A 200 response is the sign that the project is gone. Do not repeat a call whose response carries `x-should-retry: false`.